The agent object in Claude Managed Agents is where three core settings are configured: `model` (the Claude model to use), `system` (the system prompt) and `tools` (the tool list). In the Anthropic PHP SDK they are named arguments of `$client->beta->agents->create`, and sessions refer to the agent instead of repeating them. One exception exists: a session can override them for itself alone through the `agent_with_overrides` form of `agent`. Here `$tools` holds the tool list.

```php
$agent = $client->beta->agents->create(
    name: 'Coding Assistant',
    model: 'claude-opus-5-6',
    system: 'You are a helpful coding assistant.',
    tools: $tools,
);
```